**I have a working computer use agent on Claude Opus 4.8. Can I keep my existing tool declaration when I change the model to Claude Opus 5.6?**

Not if it names an earlier tool version. For computer use, a Messages API request to Claude Opus 5.6 has to declare the `computer_toolset_20260801` toolset, and declaring an older version can return a 400 error.

Plan for more than a string replacement, because the toolset also changes your agent loop. That applies to code coming from Claude Opus 5, Claude Opus 4.8, Claude Opus 4.7, Claude Opus 4.6, Claude Opus 4.5, Claude Opus 4.1, or Claude Sonnet 5. Your Claude Opus 4.8 agent is in that group, so it needs both the new declaration and an updated loop.